A class booking includes a start time, a length, and a contact address, and each can be described by a format in a Claude structured outputs schema (JSON outputs or a strict tool):

```json
{
  "type": "object",
  "properties": {
    "starts": { "type": "string", "format": "time" },
    "length": { "type": "string", "format": "duration" },
    "contact": { "type": "string", "format": "email" }
  },
  "required": ["starts", "length", "contact"],
  "additionalProperties": false
}
```

Seven other string formats are supported besides these three: `date`, `date-time`, `uri`, `hostname`, `ipv4`, `ipv6`, and `uuid`. Rules and limits on Claude 5.5 and earlier models differ in some respects.